# How to Package an x64 Release of a Zoom Meeting SDK App for Windows

These steps follow the deployment guide in the Zoom plugin for Claude, a partner-built plugin in Anthropic's `knowledge-work-plugins` repository. They apply to x64, which the guide calls the most common architecture.

**Step 1. Take only `\bin` from the SDK.** While developing, you used `\lib` for link libraries, `\h` for header files and `\bin` for runtime DLLs. A release requires just the runtime DLLs, so copy the contents of `\bin` to your app's directory.

**Step 2. Remove `bin/aomhost`.** For x64, this directory is deleted before the Microsoft runtime files are added.

**Step 3. Add the Microsoft Visual C++ (VC++) runtime DLLs.** Put them in the same directory as the SDK DLLs. The x64 list starts with these eight:

```
concrt140.dll
msvcp140.dll
msvcp140_1.dll
msvcp140_2.dll
msvcp140_codecvt_ids.dll
vccorlib140.dll
vcruntime140.dll
vcruntime140_1.dll
```

It continues with a set of `api-ms-win-core-*` DLLs (for example `api-ms-win-core-console-l1-1-0.dll`), a set of `api-ms-win-crt-*` DLLs (for example `api-ms-win-crt-stdio-l1-1-0.dll`), and finally `ucrtbase.dll`.

**Step 4. Exclude the protected files from code signing.** Eight SDK files cannot be re-signed or have new digital signatures added. Configure your signing step to skip them:

```
CptControl.exe
CptHost.exe
CptInstall.exe
CptService.exe
CptShare.dll
zzhost.dll
zzplugin.dll
aomhost64.exe
```

A new signature on these files leads to Error 105035 and fatal errors. Note that steps 2 and 3 are specific to the architecture: x86 and ARM64 builds have their own runtime DLL lists, and x86 keeps `bin/aomhost`.